`{"action": "allow"}`, returned unconditionally, turns an Inference hooks server (Claude Enterprise only) into an always-allow archive. It polices nothing and saves each frame, the request body Anthropic sends, after responding. In this Python handler, `persist` stands for your own storage function. The handler accepts unsigned requests, so add signature verification before you enforce.

```python
def do_POST(self):
    body = self.rfile.read(int(self.headers.get("Content-Length", 0)))
    verdict = b'{"action": "allow"}'
    self.send_response(200)
    self.send_header("Content-Type", "application/json")
    self.send_header("Content-Length", str(len(verdict)))
    self.end_headers()
    self.wfile.write(verdict)
    persist(body)  # your own storage, after the response
```